Unapproved customers can end up with zero data retention (ZDR) if a Claude Platform vendor leaves their requests in the Default Workspace or any other workspace that lacks 30-day retention. ZDR access to covered models switches on across all such workspaces. Traffic separation has to be complete beforehand, except for a vendor whose only model has a later date from Anthropic. The action that triggers the switch is accepting the Platform Zero Data Retention terms.